The union rule in Claude Enterprise bears on how group membership and roles determine what a member gets. For a regulated function, the relevant consequence is this: when its members sit in their own group, the union rule gives them nothing broader than that group's role. In the Claude Academy example, Pluto uses this for Payments & Trust, whose settings are isolated in a dedicated payments-eng group within Pluto's one organization.